Developers of a newsroom fact-checking tool keep getting interrupted. Their sign-in to the team's self-hosted Claude Managed Agents server runs out, and the `ant` CLI can no longer act as them until they do something about it.

The cause is the expired token from terminal login, the sign-in through the organization's identity provider. Each developer can get a new one by running the login again from the top of the extracted archive:

```bash
./cma-server-admin login https://cma.example.com
```

An administrator can have `ant` renew the token instead. The change is to add `offline_access` to `login_scopes` in the issuer entry, the provider's block under `auth.issuers` in the settings file:

```yaml
login_client_id: 0oa1b2c3d4e5f6g7h8i9
login_scopes: [openid, cma-server.access, offline_access]
```

Without that scope, running `login` again is the way to continue after each expiry.